A client that wants to narrow which events it receives from an MCP (Model Context Protocol) server has no protocol-defined CEL, JSONPath or other predicate language to write a filter in. It reads the `inputSchema` that the server publishes for the event type and passes plain key-value pairs whose meaning that server defines. This is how subscription arguments work in SEP-3415, the Events extension created on 2026-10-05, where a subscription is made with `(name, arguments)`.